**Agent can't stall mid-task: which summarizing approach?**

*I run a monitoring agent on the Claude API that has to keep working without gaps. Letting the API compact at a token count sounds the most hands-off, so I guessed it would also interrupt the least.*

Hands-off and non-blocking are different properties here. Compaction at a token threshold runs inside the request that reaches the threshold, so it cannot run in the background.

For an application that can't pause while a summary is written, choose compaction on demand. Its background option lets the summary request run while your agent keeps working, and you swap the returned block in on arrival. Both kinds are in beta. A summarizer you build yourself can also run in the background, in your own code, but then the call, the prompt and the history rewrite are yours to write.